`AnthropicOkHttpClient.fromEnv()` creates a client in the Anthropic SDK for Java and configures it using the `ANTHROPIC_API_KEY` environment variable. The client is the object through which a Java application sends requests to the Claude API, and its type is `AnthropicClient`:

```java
AnthropicClient client = AnthropicOkHttpClient.fromEnv();
```

The call takes no arguments, so the API key does not appear in this line of code.